**Connection check for a Claude Tag gateway**

The connection check is the test that the console runs when an admin connects a Claude Tag gateway, a service you run between Claude and your internal systems. It confirms that the gateway verifies each token's subject belongs to your organization. To start it, leave the **Run the check** option selected in the **Connect a gateway** dialog and click **Run check and connect**. Expect it to take up to a minute. When the check fails, the console registers nothing.